Before approving a refactor, a code reviewer wants to know what plumbing can be deleted once specialist agents are absorbed into one. The support-desk example plan in anthropics/single-agent-loop-kit, from an audit dated 2026-10-08, calls this plumbing glue (routers, classifiers, planners, context passing) and lists what goes away as subagents fold:

- the `delegate` tool and its enum of specialists (`orchestrator.py:10-24`)
- the "write the final reply from their summaries" step (`router.md:25`) and the brief/summary hops
- the router's team rules about routing order (`router.md:17-19`)
- `run_subagent` and the per-agent loop (`subagents.py:45-55`)

The last item has an exception. It stays, but only for diagnostics, the subagent that the plan has called as a tool.